Claude Approvals doesn't run on a pull request that moves a file between a path that rules cover and a path that they don't, when the policy is enforced. A rule covers a path when it matches, is in `enforce` mode, and has a `verdict`, unless its `if` excludes the repository's visibility. Claude leaves a comment saying that Approvals did not run. Where GitHub requires the check, merging takes permission to bypass that requirement.